**Q: Can I pick and choose which of my claude.ai skills end up in Claude Code? I figured every one of them had an on/off switch.**

Most do, but not all. Some of Anthropic's skills, such as `pdf` and `xlsx`, always sync to Claude Code, so a per-skill setting doesn't exclude them. For every other skill, turn it on or off in your skills settings on claude.ai, and that choice decides whether the skill syncs. If you want a machine's terminal sessions to stop downloading claude.ai skills altogether, set `syncClaudeAiSkills` to `false` in your Claude Code user settings. Run `/skills` to see what synced, listed under `claude.ai sync`.